The fingerprint stored by Claude API cache diagnostics, the feature that traces prompt cache misses, has four limits:

- **Content:** only cryptographic hashes and token-count estimates, never raw prompt content.
- **Lifetime:** it is retained for a limited time, to allow comparison against the next request.
- **Scope:** it is tied to the caller's organization and workspace.
- **Use:** it serves no purpose other than that comparison.